The developer of a language-practice app assumed that each tutoring conversation would vanish once the lesson ended. Weeks later she notices that old conversations, from an agent that looks up vocabulary on an outside tool server, still exist.

That is expected in Claude Managed Agents (beta, header `managed-agents-2026-04-01`). Her agent uses the MCP connector, which attaches Model Context Protocol (MCP) servers to an agent, and each run happens in a session. A session is a stateful resource: its transcript remains until someone deletes it. Managed Agents, the MCP connector included, is not eligible for zero data retention (ZDR). A single exception exists, for self-hosted Managed Agents under Legacy ZDR.

If she wants finished lessons gone, her app has to delete them itself rather than wait for them to disappear.